**Q: How does the legal-clinic `deadlines` skill know what a typical deadline range is for our state, and which states come included?**

A: It reads a band file keyed to your jurisdiction. In Anthropic's claude-for-legal legal-clinic plugin, plausibility bands are the typical date ranges used for a rough check on a student's due date, and they load from this path:

```
references/plausibility-bands/{state}.md
```

Here `{state}` is the two-letter code for the clinic's jurisdiction as set in its `CLAUDE.md` configuration file. Federal bands always load alongside the state file. The plugin ships two files as starting points: `references/plausibility-bands/CA.md`, which is fully populated, and `references/plausibility-bands/IL.md`, which is a placeholder structure.